**My plugin's `SKILL.md` is getting enormous with category lists and templates. Can I split that out somewhere Claude will still find it?**

Yes. A skill folder in a Claude plugin can hold supporting files that are too detailed for `SKILL.md`, sorted into three directories:

- `references/` holds documentation that Claude reads when needed.
- `assets/` holds templates, images, and data files.
- `scripts/` holds code.

Your category list fits in `references/`, and your templates belong in `assets/`. After moving them, mention each file in `SKILL.md` so Claude knows when to load it. A single instruction line is enough:

```markdown
Pick the category from `references/categories.md`
```

Do the same for every asset and script you add, pointing to it at the step where it's needed.